**I learn best from concrete cases. With a simple weather tool on Claude Haiku 4.5, how does my request differ from the one the API works with?**

Claude Haiku 4.5 strips earlier thinking blocks by default. Say you send this conversation, where the last user message is plain text and each cache breakpoint marks a spot for prompt caching:

```text
User:      What's the weather in Paris?
Assistant: [thinking 1] [tool_use]
User:      [tool_result, cache breakpoint]
Assistant: [thinking 2] [text]
User:      [text, cache breakpoint]
```

Because that final message isn't a tool result, the Claude API processes this version:

```text
User:      What's the weather in Paris?
Assistant: [tool_use]
User:      [tool_result, cache breakpoint]
Assistant: [text]
User:      [text, cache breakpoint]
```

The first assistant message is left with just its `tool_use`, and the second with just its text. The prompt cache misses from where `[thinking 1]` was.